A solo developer makes a language-tutoring app on Claude Haiku 5.5. Lessons are saved to a database, and students resume them days later. He has heard that the model's stored reasoning can't be moved between accounts and wonders whether he must build tracking for every saved lesson.

He doesn't, because his app sends every request through a single account. The rule concerns `thinking` blocks, the content blocks holding the model's thinking: those from Claude Haiku 5.5 work only in the account that produced them or in an account linked to it. It matters only when an application both stores conversations and replays them through a different account. Saving lessons and resuming them through the same account doesn't meet that condition. The restriction would become relevant if he later sent those saved lessons through another account, so that is the moment to revisit it.